Step 0.5, titled "Prove the eval can be climbed", is the gate in `/claude-api hillclimb` between having an eval and spending the first round on a Claude-powered app. Its checks must pass before round 1. Each one addresses a measurement failure that has silently wrecked a run, for example a noise floor larger than the available headroom or a mechanism that was never wired in.